**One Google service refuses every request from our Claude Tag connection, even read-only calls that create nothing. IAM looks fine. What could cause that, and can I get around it?**

Check the **Block requests that mint new credentials** checkbox on the Google Cloud connection, which is selected by default. With it selected, requests to a list of services that deal in credentials are refused entirely, so a harmless read to one of those services fails too.

If Claude needs one of the refused services, clear the checkbox and rely on your IAM grants alone. Review those grants first, since the block will no longer apply.

The block also has a gap in the other direction: on services outside that list, tool calls to Google's Model Context Protocol (MCP) endpoints aren't checked, even with the checkbox selected.